**We're building a Terraform-style tool for our Claude organization. Can it own every rate limit we have, both the per-workspace ones and the company-wide ceiling?**

It can own the workspace layer only. Anthropic's Rate Limits API, which is part of the Admin API, includes a Set Workspace Rate Limits endpoint that sets or clears a workspace's overrides. An override is a workspace-specific value used in place of the inherited organization limit. One request handles one rate limit group, so changing three groups in a workspace takes three calls.

Organization-level limits can be read through this API but not written. Raising them means going through the separate process for requesting higher limits. Setting workspace rate limits also isn't available on Claude Platform on AWS.